`preserved-thinking-migration` belongs to the `/claude-api` skill and addresses Claude API applications that change earlier turns between calls, meaning they edit, trim or reorder prior messages, `system` or `tools`. The `/claude-api latency-optimize` workflow offers it a single time, and only after reading the loop and locating such code. Two complaints can lead there: caching that isn't working, and a suspicion that the code alters history. If the developer accepts, the migration continues in the same session.